`always_allow` and `always_ask` are the two fixed permission policies in Claude Managed Agents, and they are opposites. With `always_allow`, the tool executes automatically. With `always_ask`, the session emits a `session.status_idle` event whose `stop_reason.type` is `requires_action`, then stays paused until your client sends a `user.tool_confirmation` event. Async tools are an exception to the pause: only the call asking for confirmation waits, and `session.status_idle` might not be emitted.